To keep the chart's own image digests in force while a Helm install of the MCP tunnel stack in Claude Enterprise pulls from your registry, change the repository and leave the digest alone. In practice, `repository` is the single field you fill in beneath `gateway.image` and beneath `tunnel.client.image`. If the images are ones you built for a forward proxy, add `digest` there too. The Secret used for pulling from the registry belongs in the `imagePullSecrets` list.